On a shared build machine, a developer of a sheet-music cataloging tool wants different Claude tracing behavior for one run of her Java program. The machine's environment variables are set for the whole team, and she has been unsetting and restoring them by hand in a wrapper script.

The wrapper is unnecessary. When a JVM system property and an environment variable both configure OpenTelemetry tracing in the Anthropic Java SDK, the system property takes precedence. Three such properties exist:

- `anthropic.openTelemetry`
- `anthropic.openTelemetryTracesContentMode`
- `anthropic.openTelemetryTracesMaxContentBytes`

She sets the property she needs on that one JVM launch and leaves the shared variables alone. The rule also works against the unwary: a property forgotten in a launch script overrides a later change to the environment. The environment variables themselves are read only by a client built with `fromEnv()`.